In Claude Managed Agents, `inference_geo` is pinned in the agent's model configuration. The pin fixes the geography, `"us"` or `"global"`, that serves model requests for sessions running that agent. It is not final for every session: a developer can override it for an individual session at the time the session is created. This is how data residency for inference is set in Managed Agents on supported models, while the Messages API takes the parameter on each request.